**A wildcard that admits every IAM role**

A photo-captioning service on Lambda calls the Claude API using tokens tied to its IAM role. To get a prototype running, the developer matched roles with a wildcard, and a reviewer asks who else that lets in.

In Workload Identity Federation, a federation rule's `match` block decides which tokens qualify. The prototype's value is very wide:

```json
"subject_prefix": "arn:aws:iam::123456789012:role/*"
```

The trailing `*` makes it match all IAM roles in that AWS account. Any principal able to assume any one of those roles can get a federated Anthropic token.

He should pin the complete role ARN, in the form `arn:aws:iam::<account>:role/<role-name>`, and drop the `*`:

```json
"subject_prefix": "arn:aws:iam::123456789012:role/caption-worker"
```

With the full ARN in place, the other roles in the account no longer match the rule.